# With a Calendar and Without One: Two Ways the Weekly Prep Brief Starts

A rep who types "prepare my week", "Monday prep", "weekly prep brief" or "what calls do I have this week", or who makes any other weekly planning request, triggers the `weekly-prep-brief` skill in the Common Room plugin for Claude. The skill first needs a list of meetings, and it gets that list in one of two ways.

| | Calendar connected | No calendar connected |
|---|---|---|
| Where the list comes from | The `~~calendar` connector | The user |
| What Claude is told to do | Fetch all meetings in the next 7 days, or in a range the user specifies | Ask for the upcoming external calls |
| Details per meeting | Company, date and time, external attendees' names and emails | Company name, date/time, attendee names |

Fetched calendar meetings have to be filtered. The skill keeps only external meetings, meaning those with attendees from outside the rep's organization. Internal-only meetings, one-on-ones with colleagues and recurring internal syncs are dropped.

For the case with no calendar, the skill supplies the wording of the request: "To build your weekly prep brief, I'll need your upcoming external calls. Please list them: company name, date/time, and attendee names."

Confirmation is the next step in the process. Before any research begins, Claude is to show the meetings it found, each with company, day, time and attendees, and ask the user whether anything is missing or should be excluded.